**Showing Claude's answer when the code holds a full message object**

Once a Python application keeps complete message objects from the Claude API, as tool use requires, it needs a way to get plain text back out for display. A message's `content` is a list of blocks, so the text blocks are picked out and combined, one per line break, while other block types are skipped.

```python
def text_from_message(message):
    return "\n".join(
        [block.text for block in message.content if block.type == "text"]
    )
```

Calling this `text_from_message` helper on Claude's last response yields a string ready to show the user.